# Review of a proposed custom role setup in Claude Enterprise

A colleague drafted two custom roles for a Claude Enterprise organization. Custom roles are permission sets assigned to groups, and they apply to members whose role is "Custom."

**Draft role "Reviewer":** Privacy at "Can manage," Analytics at "Can view," Identity & Access at "Can manage."

*Comment 1.* The reviewers only read settings, so Privacy should be "Can view." That shows data retention, export configuration, sharing, geolocation, and the US-only inference setting. Manage would let them edit retention periods, run data exports, change sharing settings, and configure geolocation and US-only inference. Nothing is hidden by the downgrade: "Can view" displays the same pages and settings a manager sees, with controls disabled or read-only, which is why it fits compliance reviewers, finance auditors, and security teams. Analytics is the exception, as its "Can view" level is not read-only.

*Comment 2.* Identity & Access was added so that reviewers could get per-group answers from Smart Reports MCP (beta). Where that feature is turned on, Analytics at "Can view" lets a member ask Claude about organization-wide usage and spend, and about individual sessions if an owner allows it. The group breakdown needs only permission to view Identity & Access. Lower it, because "Can manage" lets the role create and edit groups and roles, including its own definition, and turn on Owner access. That level is for trusted security and IT administrators.

**Draft role "Platform admin":** Owner access (beta) on, identity provider group mapped to Owner through directory sync.

*Comment 3.* Map that group to "Custom" rather than Owner. Owner access applies only to "Custom" users in a group assigned to the role.

*Comment 4.* Add current Owners to the group before changing their role, since the change to "Custom" removes their built-in Owner access.